**Command Reference: Slash Commands in the Salesforce Development Plugin**

The listing for the Salesforce Development plugin in the Claude marketplace says users describe what they want to build in natural language, with no slash commands to memorize. A request such as "Create an Apex service class to handle Account territory assignments" or "Deploy my changes to the sandbox and run the tests" is typed as an ordinary sentence. The plugin also includes slash commands, and six of them are grouped here by purpose.

**Org connection**

- `/login` opens browser authentication to a new Salesforce org (`sf org login web`). Setting that org as the project's default target is optional.
- `/logout` signs out of a single org or every org (`sf org logout`). It confirms before taking the destructive action.
- `/org` displays only the details of the connected org: alias, edition, API version, instance URL and username.

**Discovery and installation**

- `/discover` does one of three jobs. It shows ranked what's-next nudges across the six-stage journey, runs org feature detection on demand, or finds an uninstalled plugin that matches a specific task.
- `/plugin-install` confirms and installs exactly one uninstalled entry from the plugin catalog. If the user says no, it records an explicit decline.

**Feedback**

- `/feedback` records a quick satisfaction rating from 1 to 5 as local usage telemetry. This command is manual-only, so the model never dispatches it.